**Planning a rollout here. My messages won't change at all when I swap extended thinking for adaptive on Claude Sonnet 4.6, so cached prompts should carry over, right?**

They won't on the first call. The Claude API counts the thinking settings as part of the cached prompt, so identical messages aren't enough for a match. Replacing `thinking={"type": "enabled", "budget_tokens": 10000}` with `thinking={"type": "adaptive"}` in a Python request alters those settings, and the first request after the switch misses the prompt cache.

Expect that miss in your rollout and don't read it as a bug. It happens in the other direction too: on Claude Opus 4.6 or Claude Sonnet 4.6 you can roll back by restoring the budget between turns, and the next request misses the cache.